Ravi processes monthly reports with a Claude prompt. Most arrive as clean text, but some are scans, and he can't decide whether to leave the scans out of his tests or fill half the set with them.

Neither choice is right. A scanned report is an edge case: an unusual input that production still sends. For an eval, a test that models take on cases (inputs with expected answers), Claude Academy's Introduction to Evals course says to stratify edge cases, which means giving each kind roughly the share of cases that it has in production. If scanned reports make up 5% of what arrives, they should be about 5% of the set. Ravi should look at his real intake, work out how often each unusual kind appears, and size each group of cases to match.